On a museum's exhibit-research agent, a Python developer wants a fixed upper limit on how much the stronger model writes per consult. Her first two ideas are a very small number such as 500 or, as a loose safety net, an enormous one.

The Claude advisor tool (beta, header `advisor-tool-2026-03-01`) pairs an executor model with a higher-intelligence advisor model. In the Messages API, the limit goes on the tool definition:

```python
tools = [
    {
        "type": "advisor_20260301",
        "name": "advisor",
        "model": "claude-opus-5-6",
        "max_tokens": 2048,
    }
]
```

Here `model` names the advisor, Claude Opus 5.6, while the request's top-level `model` names the executor. Neither of her first ideas works. The smallest allowed value is 1024, which rules out 500. A value higher than the advisor model's own output cap gets a 400 error back. Anthropic suggests starting at 2048.